# Review notes: a pull request that upgrades ClaudeForFoundationModels

The pull request under review changes a project's dependency on ClaudeForFoundationModels (`anthropics/ClaudeForFoundationModels`). Its description reads:

> Upgrade from 0.1.4 to 0.2.2. We currently use `claude-opus-5`. We want server-side fallbacks, `claude-sonnet-5-5` and `claude-haiku-5-5`.

**Comment 1: the starting point is consistent.** Version 0.1.4 came out on 2026-07-24 and was the release that added `claude-opus-5`, so the model the team uses today matches the version it is leaving.

**Comment 2: fallbacks are covered.** Server-side fallbacks were added in 0.2.0 on 2026-09-09, two releases before the proposed target.

**Comment 3: Sonnet is covered exactly.** The feature that 0.2.2 reported on 2026-09-28 was the addition of `claude-sonnet-5-5`. This probably explains why the author chose that version.

**Comment 4 (blocking): Haiku is one release too late for this target.** The model `claude-haiku-5-5` was not part of 0.2.2. It was added in 0.2.3, published on 2026-10-07. Either raise the target to 0.2.3 or drop Haiku from the stated goals.

**Comment 5 (blocking): the description omits a risk.** The release that brought server-side fallbacks, 0.2.0, also carried a change marked as breaking: adoption of Xcode 27 beta 5 and replay of assistant turns, meaning the model's side of the conversation, as the API sent them. Any move from 0.1.4 into the 0.2 series crosses it, and the description should say so.

**Suggested description:**

> Upgrade from 0.1.4 to 0.2.3 for server-side fallbacks (0.2.0), `claude-sonnet-5-5` (0.2.2) and `claude-haiku-5-5` (0.2.3). Crosses the 0.2.0 breaking change.